# What Claude Code loads at the start and what it loads later

Some Claude Code configuration enters a session immediately, and some waits until it is needed.

A project's `CLAUDE.md` is in the first group. The conventions, common commands and architectural context written there go into context at session start.

The `.claude/rules/` directory, which splits project instructions into topic files, can fall into either group. The deciding factor is frontmatter: a rule without `paths:` loads when the session starts, while a rule with `paths:` loads on demand for matching files.

Model Context Protocol (MCP) servers, which supply external tools, load in two stages. In an interactive session, the servers in `.mcp.json` that you have approved load as the session begins. Their tool schemas are deferred by default and arrive on demand via tool search.

Subagent memory loads when the subagent runs. A subagent whose frontmatter includes `memory: project` has a directory under `.claude/agent-memory/` as long as auto memory, the notes Claude keeps across sessions, is on. There it maintains `.claude/agent-memory/<agent-name>/MEMORY.md`, an index of its saved notes that it creates and updates itself. The first 200 lines of that index, up to 25KB, are placed in the subagent's system prompt. This memory is separate from the auto memory of the main session, which lives in `~/.claude/projects/`.

| Item | Loads |
|---|---|
| `CLAUDE.md` | session start |
| rule without `paths:` | session start |
| rule with `paths:` | on demand |
| MCP tool schemas | on demand, by default |
| subagent `MEMORY.md` | when the subagent runs |